Effort levels need retesting when an application moves to Claude Opus 5.6 from an earlier model. The effort parameter controls how many tokens Claude spends, and two things about it have shifted. A given level does not produce the same amount of thinking as it did on Claude Opus 5.5. In addition, the default on Claude Opus 5.6 is `medium`, one level lower than the `high` default of Claude Opus 5 and earlier Opus models.